A pub-quiz generator built on Claude Haiku 4.5 writes questions about recent events, and its developer wants a rule for how recent a topic may be before he supplies the facts himself. He has seen two dates attached to the model and doesn't know which to use.

Claude Haiku 4.5 has a reliable knowledge cutoff of February 2025 and a training data cutoff of July 2025. The reliable knowledge cutoff is the date through which a model's knowledge is most extensive and reliable, which makes it the relevant one for his rule.

He can treat February 2025 as the boundary. For quiz topics after that month, including those falling before the July 2025 training data cutoff, his app can put the facts in the prompt.